**If I put a permission policy on my own `refund_order` tool in Claude Managed Agents, does the platform stop it from running?**

The platform determines the outcome, but enforcing it falls to you. Permission policies apply to custom tools just as they apply to the agent toolset and MCP toolsets. What differs is who executes the call: a custom tool runs in your application, so your code has to act on the result of the policy.

When the agent calls `refund_order`, it emits an `agent.custom_tool_use` event. Read its `evaluated_permission`, run the tool only if the call is allowed, and return a `user.custom_tool_result` event. Under `always_allow`, the default for custom tools, the call arrives at your application marked `allow`. A handler that ignores that field would run the tool regardless of the policy.